`mcp.NewBetaTools()` in the Go SDK, like `async_mcp_tool()` in Python and `mcpTools()` in TypeScript, is a client-side MCP helper that converts an MCP server's tools into runnable tools for a Claude Managed Agents (beta) self-hosted sandbox worker. The helpers keep the server's tool names and descriptions, and most schemas pass through unchanged. Where a declaration breaks a Managed Agents API rule for `name`, `description`, `input_schema`, or the size of the agent's `tools` array, you rename, trim, or inline it yourself.